**Growing a prompt in stages: from a one-line role to a few-shot Python helper**

*Stage 1: a working call.* With the Anthropic Python SDK, the starting point is a request to Claude Opus 5.6 that carries the role in `system` and the user's question in `messages`.

```python
client = anthropic.Anthropic()

message = client.messages.create(
    model="claude-opus-5-6",
    max_tokens=1024,
    system="You are a helpful coding assistant specializing in Python.",
    messages=[
        {"role": "user", "content": "How do I sort a list of dictionaries by key?"}
    ],
)

print(message.content)
```

*Stage 2: a fixed answer shape.* Suppose that every reply should be one sentence followed by one snippet. For current Claude models, few-shot (or multishot) prompting, which means placing examples in the prompt, ranks among the most dependable ways to set format, tone and structure. Aim for 3–5 carefully made examples, the number that gives the best results. They improve both accuracy and consistency. A draft might start with one:

```xml
<examples>
  <example>
    Question: How do I reverse a list?
    Answer: Use a slice with a negative step.
    items[::-1]
  </example>
</examples>
```

The `<example>` and `<examples>` tags keep the samples distinct from instructions.

*Stage 3: filling out the set.* Claude can generate additional examples modeled on an initial set, so the draft can be handed to it with a request for more.

*Stage 4: checking the set.* Claude can also evaluate the examples for relevance and diversity. A good set stays close to the questions that real users ask, reaches edge cases such as an empty list, and varies enough that no accidental pattern is picked up, such as answers that always use slices.